**Q: Our TypeScript services run Claude on Google Cloud, and another team uses bedrock-runtime. Can both use client-side fallback?**

Yes, both the language and the platforms are covered. Client-side fallback is middleware that retries a refused request on the next model in your list, and seven Claude SDKs include it: Python, TypeScript, C#, Go, Java, PHP and Ruby. On the platform side it's in beta on the Claude API, Amazon Bedrock, Amazon Bedrock (bedrock-runtime), Claude Platform on AWS, Claude Models on Google Cloud and Microsoft Foundry. For Google Cloud, that includes both the Anthropic managed and the Google managed offerings. The status is beta on every one of them, and the middleware handles calls to the SDK's beta Messages methods, so both teams should call those.